**"Professional design" requests in Claude.ai**

The phrases "professional design" and "sophisticated formatting" are ways to ask Claude in Claude.ai for a polished report. They are paired with specifics: visual hierarchy, strategic color accents and proper whitespace. A prompt can go further and name details like clean serif fonts, tight spacing and embedded PNG charts that integrate into the layout. It can also tell Claude to opt out of using its default styles.